The handover note for a weather-briefing tool for sailors says, "If the bucket's label hasn't changed, it's fine." The developer taking over wants to know if that rule is safe.

It isn't. The bucket is customer-owned storage for Enterprise Frontier Safeguards (EFS, in beta), and Anthropic checks it once a day while a workspace uses it. Some days that check is inconclusive. Then the status and the last-checked time both stay where they were, even if the bucket has stopped working. An unchanged label can mean either a working bucket or a check that reached no result.

The same gap shows in the Admin API for Amazon S3 buckets: `healthy`, the field recording whether the latest check passed, can remain `true` after a failure. For an S3 bucket, the note should instead say to watch for new objects under `slab/` or `safeguards-data/slab/` while requests are being sent.